**Q: I just cloned Anthropic's Agent SDK workshop repo and something's broken, but I can't even tell what. Where do I start?**

Start by running the workshop's built-in check:

```bash
./workshop check
```

In the anthropics/agent-sdk-workshop repository, this is the first command to run whenever something goes wrong, because it automatically catches most of the common problems. It also verifies that your API key is set, so it is the quick way to confirm a fix after you have seen "ANTHROPIC_API_KEY is not set" and edited your `.env` file. It catches most issues rather than all of them, so if it finds nothing and the agent still misbehaves, move on to the specific error message or symptom.